**Reviewing a hand-built EFS storage bucket before sign-off. Which parts does the automated test skip, so I know what to diff manually?**

For Amazon S3 customer-owned storage in Enterprise Frontier Safeguards (EFS, in beta), the Claude Console's **Test setup** leaves three areas unchecked:

- **Most of the bucket policy.** Only the two statements that refuse other setups' roles are examined.
- **S3 Inventory configurations.** These aren't checked at all.
- **The KMS key's policy and settings**, rotation included. The test confirms only that Anthropic can use the key through Amazon S3.

If you built the resources with your own tooling, compare each of these against the CloudFormation template from the **Create in AWS** step of the **Connect storage** dialog.